**In plugin-dev's feature toggle sample, does each feature get its own true/false key?**

No, the enabled features appear as items of a YAML list under a single `features:` key. The feature flag template in the plugin-settings skill's examples is `.claude/experimental-features.local.md`, and its frontmatter looks like this:

```markdown
---
enabled: true
features:
  - ai_suggestions
  - auto_formatting
  - advanced_refactoring
experimental_mode: false
---
```

The two booleans sit next to the list: `enabled` and `experimental_mode`. With `experimental_mode` set to false, only stable features are in use; the template's markdown body puts it as "Experimental mode is OFF (stable features only)." The body also spells out the three listed features: AI-powered code suggestions, automatic code formatting and advanced refactoring tools.